`claude_code.code_edit_tool.decision` is a Claude Code OpenTelemetry metric that counts permission decisions for the code editing tools Edit, Write and NotebookEdit. A decision counts whether a person made it or whether a permission mode, a permission rule or a hook made it. One exception limits the count: most Edit and Write calls that are refused by a `Read` or `Edit` deny rule do not increment the metric.